**Prompt tuning is done. What do I test next?**

*Cost search on a Claude API app: model frozen, prompt climbed, eval passing. Next move?*

Re-probe one cheaper cell. A cell is one combination of model and effort setting on the model × effort grid, and the move is called "down-left". You have two ways to take it:

- Keep the model and go one effort notch lower.
- Go one model tier lower, at the effort that just passed.

Run that single cell on your eval with the tuned prompt. The reason is that prompt cleanup can make a cheaper cell viable even though it failed earlier. As with any model or effort change, re-check prompt cache health, for example that `cache_read_input_tokens` is nonzero in responses. The final confirmation run follows this probe.